**Omitted thinking blocks: three follow-up rules (Claude API)**

An omitted thinking block stays omitted on Claude models with preserved thinking, such as Claude Haiku 5.5: after a request goes out without it, later requests must not bring it back. Thinking blocks in one turn that have no other block separating them are checked as a group, so they are all left out or all kept. A turn with an open tool call is a case for sending thinking back, so that Claude finishes the round with its reasoning.